Before recommending a messaging add-on to his courier cooperative, Emeka wants to know whether it only sends messages or also reaches the administrative side of the account, such as plans and keys.

The Bird plugin in the Claude marketplace lists tools in those areas. Its compliance tools include `compliance_identities_list`, `compliance_requirements`, `compliance_submissions_create` and `compliance_submissions_resupply`. For billing plans there are `billing_plans_get` and `billing_plans_list`. For keys there is `api_keys_create`, although connecting the plugin itself needs no pasted API key, because users sign in with Bird.

The breadth comes from how the plugin is built: Bird says the tools are generated from its live API, the same surface its dashboard runs on. Claude's reach is still limited to the permissions the signed-in user already holds, and Emeka could revoke those from his Bird profile.